The Code Modernization Playbook, a guide from Anthropic, argues that the maintenance burden on developers creates a vicious cycle: teams are constantly fighting fires rather than shipping new features, and innovation becomes nearly impossible. It says burnout accelerates as talented engineers lose motivation on outdated systems that offer little room for professional growth or creative problem-solving. The effect spreads from individuals to entire teams, the guide adds, producing a culture of resignation in which "that's just how things work here" is the default response to systemic inefficiencies.